A developer on Google Cloud (Anthropic managed) who lists Managed Agents deployment runs proves identity with a Google access token instead of an Anthropic API key. The header is still `Authorization: Bearer`, but the token is produced inline by shell command substitution when the request is made. For the beta List Deployment Runs endpoint on `claude.googleapis.com`, the curl option reads `-H "Authorization: Bearer $(gcloud auth application-default print-access-token)"`.